The ad-manager skill's Change Playbook in Anthropic's small-business plugin lists three targeting changes worth making. The first is narrowing geography to the area the owner actually services; the playbook calls spend outside the service radius the single most common fixable leak in local accounts. The second is excluding existing customers from acquisition campaigns. The third is widening an exhausted audience when frequency, how often each person sees the ad, is above 4, since a broader audience beats a new creative on a burnt one.